A photographer's agent finds one of her client's images reposted on a site where users upload content. Before anyone sends a letter, the agency's lawyer wants the issues laid out in order.

When the right at issue is copyright, the infringement-triage skill from the ip-legal plugin in Anthropic's claude-for-legal repository tells Claude to walk a fixed set of factors: ownership, registration, access, substantial similarity and fair use. The DMCA safe harbor is added only if applicable, which is a question worth raising for a site hosting user uploads.

The lawyer could start it like this:

```
/ip-legal:infringement-triage "our client's photograph was reposted on a user-upload site — copyright?"
```

Each factor is flagged as cutting toward the senior party, toward the accused, or as mixed. The skill does not conclude that the image was infringed; the attorney decides.